The api skill in the CoDesign plugin, available in the Claude marketplace, is described as holding authoritative TypeScript signatures for the CE.SDK CreativeEngine. Its description tells an agent to use it whenever three kinds of detail about an `engine.*` method are needed: the exact signature, the parameter types or the return type.